Which build of each plugin are employees actually running today? The IT manager at a construction firm answers by opening version histories one at a time.

In a Claude Enterprise organization, a single list call to the Plugins API does that work. Six fields on every plugin object describe the served version, meaning the one members receive: `display_name`, `description`, `manifest_version`, `content_scan`, `components`, and `reach`. The last reads `contained`, `privileged`, `remote`, or `null`. `served_version_id` identifies the served version, and `latest_version_id` identifies the newest one. Both IDs begin with `pluginver_`, and when they differ, those six fields do not describe the newest version.

The call needs an Enterprise Admin API key with `read:plugins`. In the Python SDK:

```python
client = anthropic.Anthropic()

plugins = client.organization.plugins.list(owner_type="organization", limit=20)

for plugin in plugins:
    print(f"{plugin.id}: {plugin.name}")
```